**Capping monthly spend or asking for more capacity on Claude Platform on AWS**

Placing a monthly limit on one workspace, or on the whole organization, requires signing in to the Claude Console for Claude Platform on AWS with the Admin role. The same role is needed to ask for higher rate limits. Invoices come from elsewhere, as AWS Marketplace handles them. The monthly limits are set on the **Spend limits** page, and the request for higher limits is made on the **Rate limits** page.